Ruth, a release engineer, compares two fix reviews. One ends with a count of zero. The other has no count at all and says a call was refused. She wonders whether both mean the fix is clean.

They mean different things under the patch review brief of the Claude Security plugin for Claude Code. A reviewer that finds no attack path ends its reply like this, with no numbered line above it:

```
PATHS: 0
```

The `PATHS:` line, which counts the attack paths found, is always last, with one exception. If the `STAGED` command is refused before the script runs, the reviewer has not seen the change. It then gives no `PATHS:` line and says that the call was refused. Ruth's first review found no attack path. In her second, the reviewer never saw the patch, so that reply says nothing about whether the fix is sound.